A new business development rep at a staffing agency has Anthropic's sales add-on installed but isn't sure how to use it. Does she need to memorize a list of commands, or can she just describe what she wants?

Either way works with Anthropic's Sales plugin, from the anthropics/knowledge-work-plugins repository. Its skills, each built for one sales task, run when the user's request matches them. A plain request such as the one below is handled by the `forecast` skill:

```
Write my forecast for this quarter
```

Skills can also be run directly by name, using the `/sales:` prefix followed by the skill's name:

```
/sales:call-summary
```

She can start with ordinary sentences and use the slash form once she knows exactly which skill she wants.